To learn which tracked champions have changed employers, a seller needs data showing both the old and the new company, not a guess from a job title. Contacts returned by a `memberJobChangedAt` query supply that through `previousCompany` and `currentCompany`. For every move, the details retained are name, previous company, new company with its domain, new title and `jobChangeDate`. Inferring a move from a title alone is ruled out. These are Claude's instructions in the watchlist skill of the Common Room plugin, a partner-built plugin in anthropics/knowledge-work-plugins.